A platform lead wants developers' coding sessions to send files only to the team's own tracker and staging sites. She searches for a list of upload destinations and expects it to cover servers running on each laptop too.

In Claude Desktop on third-party (3P), version 19.39161.0 or later, Claude can upload files from a local Code session to pages in the built-in browser. The way to control which sites receive those files is to restrict which sites Claude can open, using site lists such as `builtinBrowserAllowedDomains` and `builtinBrowserBlockedDomains`. One gap matters for her plan: the site lists don't limit uploads to `localhost`. To narrow what can be sent there, she can set `allowedWorkspaceFolders`, which makes Claude Desktop refuse a file outside both the listed folders and the session's own folder. Organizations on the Enterprise Admin Console might find that uploads aren't available to their users.